**Refreshing camera, microphone and speaker lists in the Zoom Video SDK for Web**

Lists of cameras, microphones and speakers go out of date once hardware is connected or unplugged. In the Zoom Video SDK for Web, the lists are fetched with `stream.getCameraList()`, `stream.getMicList()` and `stream.getSpeakerList()`. The Zoom plugin's example calls all three again from a handler declared without a payload parameter. That handler is attached to `device-change`, the event that signals a device was added or removed.

```javascript
client.on('device-change', () => {
  updateMicList(stream.getMicList());
  updateSpeakerList(stream.getSpeakerList());
  updateCameraList(stream.getCameraList());
});
```